**Q: I noticed Code with Claude in Tokyo ended up with an extra day called Extended. I'm guessing that was because too many people wanted to come in person. Is that the reason?**

Yes, that is the reason Anthropic gave. The company said that demand to attend Code with Claude in person "far exceeded our expectations." It added a second day, Code with Claude: Extended Tokyo, scheduled for 11 June 2026, so that it could give more people access to the event experience. The added day had a narrower audience than the main event, since it was meant just for independent developers and early-stage founders.